# Tool use inside MCP sampling: who does what

Sampling is the Model Context Protocol (MCP) feature that lets a server obtain a language model generation through the client, without holding API keys of its own. It is deprecated as of protocol version `2026-07-28`: new implementations SHOULD NOT adopt it, and existing ones SHOULD migrate to integrating directly with LLM provider APIs. Maintainers of existing servers still need to understand its tool-enabled form.

A server offers tools to the model by adding a `tools` array to the params of `sampling/createMessage`. A `toolChoice` setting can accompany the array but is optional. A server MUST NOT send such a request unless the client has declared the `sampling.tools` capability.

In version `2026-07-28`, the server places the request inside `InputRequiredResult.inputRequests` while it is processing a client request such as `tools/call`. The client answers by retrying that request, with the model's output inside `inputResponses`.

Execution belongs to the server. When the model asks for a tool, the client hands that `tool_use` response back, and the server runs the tool; neither the client nor the model does. This produces a loop: the server typically executes the requested tool uses, issues another sampling request with the results appended, and reads the new response. Because that response might hold further tool uses, the cycle repeats as many times as needed.

The flow that the MCP specification illustrates involves the user at four points. The client shows the opening request for approval or modification, the model's tool calls for review, the continuation containing tool results for approval, and the final response for approval before the server receives it.